The API version is something every request to the Claude API uses. For the Anthropic Go SDK, it is tied to the SDK's major version: requests use whichever API version was current at the time that major version was released. Version 2.0.0 of the Go SDK, for example, is the first release whose requests use API version `2026-10-21`.